**Narrowing an interval without starting a new round**

When the uncertainty around a variant's eval score is too wide to say whether it beats the baseline, more data can help without another edit to the Claude-powered app. The `/claude-api hillclimb` report builder calculates its figures from the rows it finds, so extra repetitions show up on the next rebuild and no additional `vN/` directory has to be created. For an even comparison, extend the baseline along with the variant. The extra rows are appended to each one's existing `results.jsonl`.